Keeping the latest turns of a conversation in their exact wording is possible even when other messages get summarized on the Claude API. An application can place those recent turns word for word after the summary. Anthropic announced this on September 14, 2026 as part of on-demand compaction, a beta feature on select models that lets the application decide when summarizing happens.